Sofia manages Windows laptops for an engineering consultancy and wants staff to type their server password each time instead of having an app store it. She is preparing to move Claude Desktop users to the OpenSSH client.

When the host of an SSH remote session asks for the account password, Claude Desktop's sign-in dialog shows a **Remember password for `<host>`** checkbox. To turn off saved passwords, Sofia sets `disableSshSavedPasswords` to `true` in Claude Code managed settings on each device.

Timing and delivery both matter. The setting should be in place before devices start to use the OpenSSH client, since it doesn't delete passwords that are already saved. It also has to be put on the device, because neither the Enterprise Admin Console nor a bootstrap server can deliver it.